Before a rotation student starts a sequencing analysis, her lab manager wants to know the order of work and where the student will be asked to decide something. The nextflow-development skill in Anthropic's Bio-Research plugin (knowledge-work-plugins repository), which runs nf-core pipelines, lays this out as a checklist from Step 0 to Step 6:

```
- [ ] Step 0: Acquire data (if from GEO/SRA)
- [ ] Step 1: Environment check (MUST pass)
- [ ] Step 2: Select pipeline (confirm with user)
- [ ] Step 3: Run test profile (MUST pass)
- [ ] Step 4: Create samplesheet
- [ ] Step 5: Configure & run (confirm genome with user)
- [ ] Step 6: Verify outputs
```

Two steps are gates: the environment check and the test profile must pass. The checklist marks two steps for the student's confirmation, the pipeline choice at Step 2 and the reference genome at Step 5. Step 0 applies only when the data comes from the public GEO/SRA archives.